If a gateway and an authorization server shared an address, a token that the gateway received could be replayed to the server and used as a grant. Claude Tag prevents this by letting an address play one role only: gateway, or a server's token endpoint or audience. An admin who wants to move an address from one role to the other removes the existing connection first. The rule is enforced by the connection dialogs on the **Federated agent access** page, under **Claude Tag** in the admin settings sidebar.